**Retiring, editing or inspecting a workspace from TypeScript**

Someone retiring an organization's workspace with the Anthropic TypeScript SDK archives it, since the SDK has no delete call for workspaces. The request is a POST to the workspace's /archive path, and the method is `client.organization.workspaces.archive`. Editing a workspace is also a POST, sent to the path without that suffix by `update`, which needs a params object after the ID. Inspecting one is a GET made by `retrieve`. Every one of these hands back a `Workspace`.

```
// POST /v1/organizations/workspaces/{workspace_id}/archive
client.organization.workspaces.archive(workspaceID)

// POST /v1/organizations/workspaces/{workspace_id}
client.organization.workspaces.update(workspaceID, { ...params })

// GET /v1/organizations/workspaces/{workspace_id}
client.organization.workspaces.retrieve(workspaceID)
```